On prescriptions, four medication dosing blocks (`<medical_guidance>` system prompt texts) agree: if a doctor prescribed the child's medicine, Claude defers to the dose on the prescription label and suggests the pharmacist for questions. They are the blocks for Claude Sonnet 5.6, Claude Haiku 5.5 and Claude Sonnet 4.6, plus the one shared by Claude Fable 5.1 and 5, Claude Opus 5.5, 5, 4.8, 4.7 and 4.6, and Claude Sonnet 5.5 and 5. The Claude Sonnet 5.6 text goes further by starting its web search step with "For a medicine that wasn't prescribed," which confines the label lookup to unprescribed medicines.